**I'd love for our pilot teams to share what they're learning with other departments. Does Anthropic suggest a format for that?**

It does. Anthropic's "Enterprise AI Transformation Guide for Life Sciences" suggests structured opportunities for cross-functional learning, and its example is a monthly AI showcase where pilot teams present their work. The guide says these sessions should include three things:

- Live demonstrations in scientific or regulatory workflows
- Before-and-after comparisons of documentation time or analysis speed
- Open discussion of the validation approaches and safety considerations that teams discovered along the way

The purpose given is to evangelize AI adoption and foster knowledge-sharing.